`poll_status` reports the live state of Anthropic's JWKS (JSON Web Key Set) polling for a Claude API federation issuer (beta). It is populated on single-issuer retrieval and on list responses, archived issuers included. The value is typically null for inline-key issuers, which have no polling, and also when poll status is temporarily unavailable or polling has not started yet.

```json
{
  "poll_status": {
    "consecutive_failures": 0,
    "last_fetched_at": "2019-12-27T18:11:19.117Z",
    "next_poll_at": "2019-12-27T18:11:19.117Z"
  }
}
```